**Prompt wording compared with the run's layout in Clinical Trial Forecast**

The Clinical Trial Forecast skill, from the anthropics/life-sciences repository, runs in Claude Science and gives each step of a trial forecast to a separate sub-agent, or helper. The prompts these helpers follow do not always match the files of an actual run. The table sets three things a prompt may say beside what they mean in a run.

| A prompt says | In the run |
|---|---|
| A path written `data/...` | The same path in the project folder, without `data/` |
| The "intake" | The file `intake/notes/background.md`, when the person supplied background |
| Put paper requests in `paper_requests` | The helper does so; the run lists them in its closing note |

The first row follows from a broader rule: paths in the prompts are read relative to the project folder. That folder's full path is given in the step's brief, the instructions a helper receives for its step.

The second row carries a condition. The word "intake" maps to `intake/notes/background.md` in the case where the person running the forecast provided background material.

The third row differs from the other two, because the prompt's instruction stands as written. A helper that wants a paper records the request in the `paper_requests` field, as the prompts direct. What changes is the request's destination. The run does not send these requests anywhere, and it lists them in its closing note instead.